**Handoff note: who does what when setting up an EFS bucket on Google Cloud**

You are taking over our rollout of customer-owned storage for Enterprise Frontier Safeguards (EFS), a beta on Claude Platform. The feature keeps a workspace's Sealed Safety Data in a Google Cloud Storage bucket of ours. Three people have a part.

**The Google Cloud policy administrator goes first.** Before anything is created, this person confirms that our organization's policies let the setup file build its resources and give Anthropic access to the bucket.

**The project owner reviews role holders.** Viewers on the project can download objects from all of its buckets. That includes Transcripts and Safety Case files, which are unsealed and therefore readable once downloaded. Editors and Owners can additionally alter or delete the objects. If our second Anthropic organization asks to share the project, agree only if we accept that access.

**The Organization Admin in the Claude Console connects the bucket.** In the Anthropic organization whose workspaces will use it, open the Data retention page at platform.claude.com/data-controls/retention, choose **Organization**, click **Connect storage**, and select **Google Cloud Storage**. Contact the Anthropic account team if the button is missing or unavailable, or if the provider is marked **Not available yet**.

**Still undecided: Console or script.** The Console path is to download a Terraform file, apply it, and test the result. The Admin API path registers the bucket and later activates it through the API, but the step between them is still a Terraform file that is downloaded from the Console and then applied. A script cannot remove that download.